Tools declared with `defer_loading` start outside the comparison that the Claude API makes for preserved thinking, the check of each replayed `thinking` block against its system prompt, tools and earlier messages on models such as Claude Mythos 5.2 and Claude Opus 5.5 or later. The exemption lasts only while nothing has named the tool. As soon as a tool result, a tool-search result or a `tool_addition` names it, the tool is part of what gets compared.